Edits that seem to be missing from a design system in Claude may have been made on the old site after the design system had already moved. Such changes were never transferred, and the remedy is to redo them in Claude. The copy left at claude.ai/design is the original in standalone Claude Design, which stays there after a move and is read-only for all users.